**The `maxEffortLevel` setting in Claude Code**

`maxEffortLevel` is a Claude Code setting that puts a ceiling on the effort level. It was added in version 2.1.267, released on September 9, 2026. The setting can be placed in two spots: at the top level of the settings, or per model under `modelSettings`. The cap applies on every provider, and Bedrock, Vertex and Foundry are included. It is an upper limit only, so a user remains free to choose an effort level below the cap.